A research lab installs Claude Desktop with a shell script that drops a configuration file on each workstation. After an update, the lab's sysadmin saw people pulling more kinds of files from remote servers than before.

The beta key `remoteFileDownloads` controls file downloads from SSH hosts and WSL in Code. From Claude Desktop v6.6395.0 (2026-11-17), leaving it unset allowed all but blocked file types. Device policy for the app, a configuration server, the Admin Console or managed Claude Code settings kept it `limited`. A script-installed file did not.

Because the lab used a script-installed file, the sysadmin had to set `limited` in that file:

```json
{
  "codeSurface": {
    "remoteFileDownloads": "limited"
  }
}
```

The key's other values were `all` and `none`.